The OAuth library in a property-management app puts credentials in an HTTP Basic header by default. Its developer sees her requests to `auth.claude.com` fail and considers moving the credentials into the URL as a quick fix.

Neither location works in Claude Platform OAuth, which is in beta. Credentials in a URL query string are rejected by `auth.claude.com`. An HTTP Basic `Authorization` header isn't read for credentials at all, and the pushed authorization request (PAR) endpoint can refuse a request merely for having one, so she should configure the library to omit it.

Credentials go in the body of each `POST` to the PAR, token and revocation endpoints. Two formats are accepted: JSON, or form encoding (`application/x-www-form-urlencoded`). Whichever she picks, the `Content-Type` header has to match the format of the body.